# Runbook: reporting Claude Tag configuration for every Slack channel

**Purpose:** Produce a report of how Claude is configured in every channel, one of the cases that a Claude Tag settings audit is meant for. The other two are explaining Claude's behavior in a single channel and finding where access to a sensitive system is attached.

**Availability:** The Claude Tag API is in beta and open only to Claude Enterprise organizations.

**Collect settings**

- [ ] Call List Slack Workspaces with `include_inherited` set to `true`.
- [ ] Call List Slack Channels once per workspace, with the same parameter. Identify the workspace by the Slack ID in its `slack.workspace_id` field, and don't send the `slws_` ID.
- [ ] If a Slack Enterprise Grid is connected, add the channels stored under the Grid's ID.
- [ ] Confirm that every page of every list was read.

**Collect access**

- [ ] Call List Bundles. A Bundle is a named set of access, such as connectors and repositories.
- [ ] List the targets of each Bundle, meaning its attachments to channels and workspaces.
- [ ] Join targets to the inventory. An `slch_` ID maps to one channel, and an `slws_` ID maps to a workspace together with its channels.

**Fill the gaps**

- [ ] Open claude.ai and look for access and channels that the API's lists omit. One example is a Bundle attached to the Slack defaults, the organization-wide values, because targets show only channels and workspaces.

**Evaluate**

- [ ] Flag each setting or access grant that the organization's policy forbids. Examples are Claude being on in a channel that was never approved, or a guest policy of `allow`.